A coworking space's booking app already sorts member tickets with a Python function that calls Claude Haiku 5.5 (`claude-haiku-5-5`). The developer pastes in Anthropic's evaluation version of `classify_support_request()`, and the old call `summary, intent = classify_support_request(text)` fails right away.

The two versions share a name but have different inputs and outputs. The deployed function takes only `ticket_contents` and returns the summary and the intent, meaning the category label. The evaluation function adds a second argument, `actual_intent`, which is the known label from a test case, and it returns four values:

```python
# Deployed version
summary, intent = classify_support_request(ticket_contents)

# Evaluation version
summary, intent, correct, usage = classify_support_request(
    ticket_contents, actual_intent
)
```

Here `correct` says whether Claude's intent matched `actual_intent`, which feeds the accuracy figure. `usage` holds the API call's input and output token statistics, from which cost per classification is calculated.